Copying a long sample request into a brewery's inventory app, a developer can't tell which fields are essential and which are extras that could be deleted. For starting a Claude Managed Agents session (one stateful run of a pre-created agent), only two parameters are required: `agent`, given as a string or an object, and `environment_id`, a string naming the environment that serves as the container template.

```ts
// TypeScript SDK
const session = await client.beta.sessions.create({
  agent: agent.id,
  environment_id: environmentId,
});
```

Everything else is optional: `title`, `resources`, `initial_events`, `vault_ids`, `budget`, `async_tools` and `metadata`. Some of the optional fields deserve a decision up front, though. `vault_ids` and `async_tools` are create-only, a `budget` cannot be added afterward, and memory stores in `resources` attach only at creation. A session created without `initial_events` sits in `idle` and starts no work yet.